# What Claude Duet costs and what it consumes

Claude Duet is a research preview of Claude that works in a user's connected apps from its own computer in the cloud. Access is by waitlist in the US, India, Indonesia, Brazil, and Japan. For the duration of the preview, it comes with Pro, Max, and Ultra plans and carries no extra charge.

Free of extra cost does not mean free of limits. Claude Duet draws on the plan's existing usage limits, including any five-hour session limit and the weekly limits, at the same rate as chats in Claude. The difference from ordinary chat lies in background work. The morning brief and check-ins count as usage, so a user may reach the limits sooner than with chat alone.

Model selection is not a control the user has during the preview. Claude Duet runs on Claude Opus 5.5 and decides for itself how much effort a job needs. Its browser is likewise closed to the user, who can neither watch it work there nor take over.

Monitoring is periodic rather than continuous. Claude Duet checks accounts at set intervals, which leaves gaps in which an urgent item can arrive. It can also err, for instance by misreading a thread or misjudging urgency, so drafts and approval requests should be reviewed before they are confirmed.

To give people room to try the product, Anthropic adds full *limit resets* to their accounts during the preview. One reset refills both the five-hour session limit and the weekly limits. Pro accounts receive three, while Max and Ultra accounts receive one. The user decides when to spend a reset, in **Settings > Usage** on the web or in Claude Desktop. Any left unused expire on December 15, 2026.